**Looking for the text behind an auto mode policy name**

Suppose Claude Code's auto mode classifier blocks a tool call and the notice reads `[Destructive or Unwanted Actions]`. That label names a broad category that the server-side classifier gave as its reason, so there is no wording to look up for it locally. Running `claude auto-mode defaults` won't print text for this policy name. To understand the block, read the call itself in the conversation or under **Recently blocked** in `/permissions`.